**A file under `/root` that the session can't access**

Suppose the shell behind the Claude API bash tool (`bash_20250124`) runs as a low-privilege user, and a command from Claude touches `/root/sensitive-file`. Bash refuses. The application should report the refusal by sending bash's own wording back and labeling the call as failed. It does this with a `tool_result` block whose `is_error` field is `true`:

```json
{
  "type": "tool_result",
  "tool_use_id": "toolu_01A09q90qw90lq917835lq9",
  "content": "bash: /root/sensitive-file: Permission denied",
  "is_error": true
}
```